Reaching Claude through Microsoft Foundry from a C# application calls for a platform-specific package and client. For credentials there are two choices: provide them explicitly, or use `DefaultAnthropicFoundryCredentials.FromEnv()`. The Anthropic C# SDK ships its Foundry support on NuGet under the name `Anthropic.Foundry`, and the class that uses those credentials is `AnthropicFoundryClient`.